To fill the Arabic column of a product catalog from French descriptions, a developer wants Claude to know both ends of the job and to return nothing except the converted text. Stating only "into Arabic" leaves out one of the two languages, and both should be named:

```
Translate the user's message from French to Arabic. Respond with only the translation.
```

This follows the pattern Anthropic gives for a translation prompt on Claude Platform: source language, target language and an optional restriction on the output.